**Step 2 of tres-data-collection-commit**, a TRES Finance plugin skill for Claude Code, asks the user "What do you want to collect?" It uses the `AskUserQuestion` tool if available and plain text otherwise. The answer maps to the GraphQL parameter `balancesOnly`: full data collection is `false`, and balances only is `true`. The value is later passed to the mutation that starts collection in Tres Finance:

```graphql
mutation TriggerCommit(
  $balancesOnly: Boolean
  $internalAccountIds: [ID]
) {
  triggerCommit(
    balancesOnly: $balancesOnly
    internalAccountIds: $internalAccountIds
  ) {
    status
    message
    commitId
  }
}
```